Google managed or Anthropic managed? That label in parentheses after "Claude Models on Google Cloud" settles which pip command a Python project needs for the Anthropic Python SDK. A project on the Anthropic managed offering runs `pip install "anthropic[google_cloud]"`. One on the Google managed offering uses the other add-on, even though its name lacks the word "google", and runs `pip install "anthropic[vertex]"`.